**`prefix_mismatch_behavior: "error"` on Claude Sonnet 5.5**

`thinking.block_binding.prefix_mismatch_behavior` set to `"error"` makes the Claude API reject, with a 400, a request whose thinking block no longer matches its conversation prefix. The prefix is the system prompt, the tools array and every earlier message. Leaving the block itself intact does not help, as this Python SDK history shows:

```python
edited_history = [
    {"role": "user", "content": question + " Thanks!"},  # edited
    {"role": "assistant", "content": response.content},  # unchanged
    tool_result_turn,
]
```

Accounts created on or after August 31, 2026 get the 400 by default. Older accounts can opt in with the `thinking-binding-controls-2026-08-01` beta header.